The lead engineer of a veterinary clinic's intake assistant keeps a config file of Claude models the app may call. Her code tidies old messages before resending a chat along with Claude's earlier reasoning, and she wants to know which models will object.

The ones to flag have preserved thinking. They run a prefix check: every thinking block (Claude's returned reasoning) that is sent back is tested against the `system`, `tools`, and messages that preceded it when Claude produced it. Nine models do this:

* Claude Fable 5.2 and Claude Fable 5.1
* Claude Mythos 5.2 and Claude Mythos 5.1
* Claude Opus 5.6 and Claude Opus 5.5
* Claude Sonnet 5.6 and Claude Sonnet 5.5
* Claude Haiku 5.5

They run the check on the Claude API and on some cloud platforms. For these models, she should leave old messages untouched and add updates as new messages at the end.